**I've been building desktop apps for years, but this one's odd: my Zoom Video SDK app on macOS shows participants or video that don't match what's really going on in the session. That has to be a permissions or entitlements thing, right?**

Probably not, going by the Zoom plugin's Video SDK macOS troubleshooting guide in Anthropic's `knowledge-work-plugins` repository. It files permission prompts and entitlements under unavailable camera, microphone or sharing. Your symptom matches a different heading, "Render or participant state mismatch", which has its own two remedies.

First, reconcile your UI updates with the order of delegate events, so that what the interface shows follows the sequence in which those events arrive. Second, handle reconnect and window lifecycle transitions explicitly in your code.